**What problems does Windsurf claim to solve that other AI coding assistants don't?**

Anthropic's case study says Windsurf, the Claude-powered AI coding platform, addresses two fundamental challenges in AI coding: speed and codebase understanding. On speed, the case study says many AI assistants force developers to wait for responses, while Windsurf's infrastructure expertise enables instant interactions. Anshul Ramachandran of Windsurf put it this way: "Most AI systems make you wait around for results. We made ours fast enough to feel like a real-time collaboration with the developer." Codebase understanding, the second challenge, refers to parsing and working with enterprise-scale code.